**Calling a Claude model hosted in another AWS region**

Suppose your code connects to Amazon Bedrock in us-east-1, but the Claude model you want runs in us-west-2. Requesting the plain model ID from there would fail, and keeping your own list of which region hosts which model is a chore. Bedrock offers a way around both: AWS can forward the request on its own to a region where the model exists, regardless of where you connected. The feature that provides this routing is the inference profile.